# Annotated trace: the life of `ref_3` in a browser use session

This trace follows one element reference through a session between `claude-opus-5-6` and an executor, the application code that runs calls for the browser use tool (`browser_toolset_20260801`).

**Turn 1: a scoped read.** The page is large, so Claude calls `read_page` with `{"filter": "interactive"}` and receives a focused result:

```text
link "Getting started" [ref_2]
textbox "Search docs" [ref_3]
button "Search" [ref_4]
```

The bracketed tags are element references, which only `read_page` and `find` produce. The executor assigned them and recorded which node each stands for, here by accessibility-node ID; a stored selector would also serve. On a typical page this kind of tree read often uses fewer input tokens than a screenshot, and Claude can act on the tags at once.

**Turn 2: using the tag.** Claude sends `left_click` with this input, and the executor looks up the node and clicks it:

```json
{ "target": { "type": "ref", "ref": "ref_3" } }
```

**Turn 3: a second read.** Claude reads the same tab again. The search box keeps the name `ref_3`. Renumbering before the tab navigates would silently invalidate references that Claude still holds.

**Turn 4: navigation.** The search submits and a new page loads. A reference belongs to the tab that produced it and lasts until that tab navigates or its DOM changes materially, so `ref_3` is finished.

**Turn 5: a stale call.** Should `ref_3` arrive again, the API won't flag it, because it can't detect stale or unknown references. The executor returns an error result: `Error: ref_3 is stale or not found on the current page. Re-read the page to get fresh references.` Claude then reads the new page.

**Turn 6: a visual check.** The user asks whether a diagram rendered. Rendering state, images and layout call for `screenshot`, not a tree read.